**Finding Agent SDK session data in Redis**

The main transcript of a session is in the list `{prefix}:{projectKey}:{sessionId}`, one JSON entry per element. Subagent transcript entries are in separate lists named `{prefix}:{projectKey}:{sessionId}:{subpath}`. To learn which subpaths a session has, read the set `{prefix}:{projectKey}:{sessionId}:__subkeys`. To see a project's sessions with their mtime in milliseconds, read the sorted set `{prefix}:{projectKey}:__sessions`, which maps sessionId to that value. These four key types are the scheme of `RedisSessionStore`, the reference session-store adapter (copy-in code, not published to npm) for the Claude Agent SDK for TypeScript.